**Q:** I've been pasting slow functions into Claude.ai one at a time, and that's been fine so far. At what point does Anthropic suggest moving to Claude Code for performance work?

**A:** Anthropic's article "Optimize code performance quickly," dated October 6, 2025, names three situations for Claude Code, its agentic coding tool that runs in the terminal. The first is when a performance issue spans multiple files. The second is when the fix requires coordinated changes across services. The third is when you need automated testing to verify that an improvement worked. For a single slow function, for validating an optimization approach, or for quick analysis without environment setup, the same article points to the Claude.ai browser interface.